A paging loop that checks `has_more` will not work for Claude Enterprise local sessions, because that field is absent; the end is signaled by a `null` `next_page`. Until then, each `next_page` token goes into the `page` query parameter, and there is no way to move backward. Pages contain 100 items unless `limit` is changed, 500 being the ceiling, in reverse chronological `created_at` order with server-fixed tie-breaking. These rules govern the Compliance API endpoint `GET /v1/compliance/apps/sessions/local`.